An IT helpdesk agent on the Claude API asks, in a single response, for a laptop's inventory record, its software licenses and its ticket history. The trace shows the three lookups running one after another inside a `for` loop, and employees wait for their sum.

Claude calling several independent tools in one response is parallel tool use, and the saving depends on the application. Three things need to hold. The code must not disable parallel calls, so check the request for that first. The application must execute the calls concurrently rather than in a loop. And every result must go back in one user message, placed before any text in that message.

Not every tool belongs in the concurrent group. A tool that reassigns a license has a side effect, and one that must follow another has an ordering requirement; these may need to stay sequential.